Some tool calls from a food-truck ordering agent go straight through, while others stop and wait for a person. The developer wants to know when he should expect to be asked.

In Claude Managed Agents, a tool call waits for approval in two cases. The first is an `always_ask` policy. The second is an `auto` policy when the server reaches no determination about the call.

If he is attached with `ant beta:sessions connect` (`ant` CLI 1.32.0 or later), either case changes the terminal's input line into the prompt **Allow tool call?** The status bar also shows that the session is waiting for his approval. He picks **Yes**, **No**, or **No, and tell the agent why**, and the CLI passes his answer to the session as a `user.tool_confirmation` event.